**Plugin is one folder in our monorepo. How do I point a Claude Code marketplace entry at just that folder?**

Use a `git-subdir` source, which is meant for a plugin that is a subdirectory of some other repository, such as a monorepo. In the plugin's entry in `marketplace.json`, set `url` to the repository and `path` to the folder:

```json
{
  "name": "my-first-plugin",
  "source": {
    "source": "git-subdir",
    "url": "your-org/monorepo",
    "path": "tools/my-first-plugin"
  }
}
```

The `url` field takes either a git URL or an `owner/repo` GitHub shorthand, which the example uses. Claude Code first fetches this source when the plugin is installed, so a wrong `path` shows up then. Try an install yourself before sharing the marketplace.